**Q: I'm new to this. What does a step-by-step workflow actually look like inside a Claude skill?**

It can be numbered markdown steps, each naming an MCP tool (a connected service's tool) to call. Anthropic's "The Complete Guide to Building Skills for Claude" illustrates sequential workflow orchestration with a sample customer-onboarding workflow:

```markdown
## Workflow: Onboard New Customer

### Step 1: Create Account
Call MCP tool: `create_customer`
Parameters: name, email, company

### Step 2: Setup Payment
Call MCP tool: `setup_payment_method`
Wait for: payment method verification

### Step 3: Create Subscription
Call MCP tool: `create_subscription`
Parameters: plan_id, customer_id (from Step 1)

### Step 4: Send Welcome Email
Call MCP tool: `send_email`
Template: welcome_email_template
```

The tool names are examples. The workflow creates the account, sets up payment and waits for the payment method to be verified, creates the subscription using the customer ID from step 1, and finally sends a welcome email.